**Spreading one conversation across several organizations**

Developers who route traffic across multiple accounts (organizations, on the Claude API) should keep each Claude Opus 5.6 conversation in the account where it began. When a later request comes from an account that is neither the original nor linked to it, the API discards the model's earlier reasoning from that request. Claude Opus 5.5 has no such restriction. The rule exists because Claude Opus 5.6's thinking blocks are tied to the account that generated them.